A commercial cleaning company's owner finds a bid invitation from an office park and wants to start writing tonight. Deep in the paperwork is an insurance minimum higher than what he carries.

The proposal-builder skill in Anthropic's Small Business plugin has a rule for this in its gotchas file. Before drafting any response to an RFP (request for proposal), Claude should run a go/no-go check on the mandatory qualifications. A full RFP response is an evening of work, and if a required qualification can't be met, that evening is wasted. Writing the whole response and raising the insurance requirement at the end is the failure the file names. Its example of the check reads:

```
Go/no-go: requires a USD 2M umbrella, you carry USD 1M. Disqualifying unless you
can bind more before the 8th. Worth checking before I write the rest?
```

The owner can then check his coverage before any drafting begins.